The setup component (`setup`) in a Claude Enterprise MCP tunnel install calls the tunnel certificate API, and that API is in beta. This component creates the server certificate for `mcp-proxy` and the certificate authority (CA) that signs it, adds the CA to the tunnel with a setup token so Anthropic can verify the certificate, and renews the certificate on scheduled runs. The one exception to its use of the beta API is an install where you provide your own certificates. The tunnel itself connects private Model Context Protocol (MCP) servers to claude.ai.